**Q: I cloned a repo and never accepted the trust prompt. If I run Claude Code there with `-p`, the hooks inside its project skills can't run, correct?**

That assumption is wrong. Hooks written in the YAML frontmatter of a project skill follow the same workspace trust rule as hooks in settings files, which means they can run under `-p` in a folder you haven't trusted. Like any skill hook, they don't run before you or Claude invoke the skill.

Project subagents are treated differently in Claude Code. Their frontmatter hooks wait until you accept the workspace trust dialog for the folder the agent file came from, and running a `-p` session isn't counted as accepting that dialog.